Revocation of `ANTHROPIC_ENVIRONMENT_KEY`, the environment service key for self-hosted sandboxes in the Claude Managed Agents beta, is validated on every request. A worker uses this key to poll its environment's work queue and to submit results to sessions. Because the check happens per request, revoking the key takes effect on the next call that the worker makes.